The `recalc.py` script, part of the xlsx skill in the excel-demo of anthropics/claude-agent-sdk-demos, uses LibreOffice to compute formula values. On its first run it sets up a LibreOffice macro automatically. Each run recalculates all formulas in all sheets and scans all cells for Excel errors such as `#REF!` and `#DIV/0!`. The result comes back as JSON that gives detailed error locations and counts. According to the skill, the script works on both Linux and macOS.